**Decision guide for owners: scheduling crm-autopilot's standing mode**

The crm-autopilot skill belongs to the small-business plugin in Anthropic's anthropics/knowledge-work-plugins repository on GitHub. Its standing mode is a scheduled sweep that keeps the CRM (the business's record of contacts and deals) current without the owner having to remember to use the skill.

**How often should it run?** The skill says weekly or twice a week fits most businesses, matched to how often the owner actually talks to customers. Daily is usually too often, because there isn't enough new activity and the report becomes noise. Claude is told to ask once at setup and then leave the cadence alone:

```
Weekly on Monday, or twice a week? Weekly works for most people — daily
ends up being a lot of empty reports.
```

**Which part of the report needs reading?** The first section, "Needs you", is the one to act on. "Logged automatically", "Proposed field updates" and "No next step set" follow for checking. The report never opens with everything logged, since that reads as noise and trains the owner to skip it.

**Why does it list deals without a next step?** An open deal needs an owner, a next action and a date. The skill holds that deals lacking any of these quietly die, and that surfacing them is most of a run's value.

**What happens if a week goes by unread?** Nothing irreversible should happen. Standing mode must never on its own send a follow-up, delete anything, create a deal, close a deal or mark it lost, or change a deal stage. Stage drives forecasts the owner reports to others. Each such action is proposed and waits for the owner.